Prefill and decode are the two phases of a Claude Code request. During prefill, the model reads the input tokens: the system prompt, `CLAUDE.md`, the user's message, files Claude has read and command output. During decode, it writes output tokens, meaning its thinking, tool calls and visible text, one at a time. A 200-token response is 200 runs of the model in sequence. Lydia Hallie's August 2026 article explains that decode keeps the GPU busy much longer per token, which is why output is priced at roughly 5x input.